For handling tasks from a Claude chat, three tools are named for creating, completing and deleting them:

```
create_task
complete_task
delete_task
```

For sequences, four more tools cover creating, getting and deleting an enrollment, plus deleting a sequence:

```
create_sequence_enrollment
get_sequence_enrollment
delete_sequence_enrollment
delete_sequence
```

Both groups are part of the tool list of Unify, a plugin in the Claude marketplace for finding, enriching and sequencing sales prospects.